**Q: Which fonts do the small-business plugin's pages use, and what if our company typeface isn't a Google font?**

The house fonts in Anthropic's small-business plugin are Zilla Slab (`--font-display`), Public Sans (`--font-body`) and IBM Plex Mono (`--font-mono`). They load from Google Fonts, which the plugin's style guide calls the one host the Artifact sandbox allows:

```html
<link rel="preconnect" href="https://fonts.googleapis.com">
<link href="https://fonts.googleapis.com/css2?family=Zilla+Slab:wght@500;600&family=Public+Sans:wght@400;500;600&family=IBM+Plex+Mono:wght@500&display=swap" rel="stylesheet">
```

If your brand font isn't on Google Fonts, the guide says to keep the house default rather than fight the CSP, the sandbox's content security policy. Its reasoning is that a close, working substitute beats a font that silently fails to load.